**I'm new to travel software and saw Amadeus Travel Builder in the Claude marketplace. What is it meant for, and do I have to study the API documentation before I start?**

According to its marketplace listing, the Amadeus Travel Builder plugin is for building applications that include travel-related capabilities on live Amadeus data, using the Amadeus Travel Builder APIs. The capabilities it names are flight search, tour and activity recommendations, real-time pricing and booking links, and airport and city lookup, along with other travel capabilities that it doesn't itemize in that summary. As for documentation, the listing says you can expose these features "with no API docs to read first." That is the listing's own claim about the plugin, which is made by Amadeus.